Restarting Claude Code for every small script change is wearing on Gabriel, who just wants to see whether his validation script accepts or rejects a given file write.

The hook-development skill in the plugin-dev plugin shows how to test a command hook, a bash command run on a Claude Code event, straight from the shell. Hooks receive JSON on stdin, so he pipes in a sample and checks the exit code:

```bash
echo '{"tool_name": "Write", "tool_input": {"file_path": "/test"}}' | \
  bash ${CLAUDE_PLUGIN_ROOT}/scripts/validate.sh

echo "Exit code: $?"
```

Exit code `0` is success and `2` is a blocking error. To confirm that a hook outputs valid JSON, the skill captures the output and passes it to `jq`:

```bash
output=$(./your-hook.sh < test-input.json)
echo "$output" | jq .
```